**Q: After the error check passes, which formulas does the dcf-model skill in Anthropic's financial-services repo have Claude spot-check?**

It names three spot-checks to run before delivering a discounted cash flow (DCF) model. Claude tests one free cash flow (FCF) formula to see that it references the correct assumption rows. Claude changes the case selector, the cell that picks the Bear, Base or Bull scenario, and confirms that the consolidation column updates. That column pulls the chosen scenario's values with a formula such as the following, where `$B$6` is the selector:

```
=INDEX(B10:D10, 1, $B$6)
```

Last, Claude verifies that revenue formulas reference the consolidation column rather than nested IF formulas. A Year 1 revenue formula looks like `=D29*(1+$E$10)`, where `$E$10` holds the consolidated growth value.